The job calls for 50 brackets, and a plater's price looks attractive, but the plater accepts no order under 100 pieces. A production planner asks whether that price can really be used for the run.

In Anthropic's claude-for-manufacturing plugin, the supplier-bid contract stores the smallest accepted order as `moq`, the minimum order quantity. An `moq` above the quantity in question gets flagged, because the price does not buy that quantity.

Two skills apply the rule. The comparison in `supplier-quote-request` checks `moq` against each price break (a quantity with its price) and flags the affected break. The `quote-build` skill checks it against the quote's own quantity and flags the outside-processing line when the minimum is higher. With `moq: 100`, the planner would see a flag on a 50-piece break and again on a 50-piece quote line.